**I only want Claude's last answer after all the tool calls finish. With the SDK tool runner, do I have to check stop reasons to find it?**

You don't, and this is simpler on the runner than in a manual loop. The tool runner (beta; Python, TypeScript, Java, Go, Ruby, PHP and C#) yields one assistant message per iteration. Iteration ends when Claude stops calling tools, so the last message you received is the final response. Most SDKs also have a one-shot variant, named `runner.until_done()`, `runner.runUntilDone()` or `RunToCompletion()` depending on the language.

One version caveat applies with server-side tools: releases before `anthropic` 1.1.0 and `@anthropic-ai/sdk` 0.121.0 end the runner on a `pause_turn` response and return it as the final message, with no error.